Two engineers maintaining a deployment bot disagree in code review. One wants to delete old turns after the conversation has been summarized. The other wants to leave the list alone. Their bot launches builds through async tools, whose calls can keep running while the conversation moves on.

Under threshold compaction (Messages API, beta `compact-2026-01-12`), the summary arrives in a `compaction` block, and the API ignores every content block that comes before it. That permits two approaches:

- Leave the original messages in the list, and the API removes the compacted content.
- Drop the compacted messages in client code, sending only the `compaction` block and what follows.

For this bot the second engineer has the safer plan. A tool call can still be running at the `compaction` block, so with async tools only keeping the originals is always safe. The originals must also stay whenever the block's `content` is `null`.